**Keeping the event loop free during a tool's HTTP call**

Avoiding a blocked event loop is the reason to skip `requests` when a Python agent tool talks to a web service. An awaited request from an async HTTP client fits the job, and the Claude Agent SDK workshop (`anthropics/agent-sdk-workshop`) picks `httpx.AsyncClient` for it:

```python
import httpx

async with httpx.AsyncClient() as client:
    resp = await client.get(...)
```

The advice follows from how custom tools are declared: every handler decorated with the Claude Agent SDK's `@tool` is an `async def` function.